# τ-bench as a Stand-In Eval

Anthropic's Picking the Right Model workshop, part of the Code with Claude conference, teaches attendees to audit an LLM evaluation suite and then sweep it across models and inference parameters. Both steps need an eval to work on. For attendees who arrive without one, the anthropics/cwc-workshops GitHub repository includes `rightmodel/TAU_BENCH_SETUP.md`, a guide to installing τ-bench. Anyone who already has an eval skips that file entirely and points the `eval-audit-and-sweep` skill at their own code.

## What the benchmark measures

τ-bench is an open-source benchmark from Sierra that tests agentic tool use. In each task an agent holds a multi-turn conversation with a simulated user and calls domain tools along the way, such as tools to look up reservations, change flights or issue refunds. Scoring is pass/fail: a task passes when the final state of the database matches the goal.

## Which repository to use

Two repositories carry similar names. Sierra marks the original `tau-bench` repo as outdated, and the maintained one is `sierra-research/tau2-bench`. The version labels do not line up neatly: a clone of `tau2-bench` delivers the current τ³ task set, with fixed airline/retail domains, while the command-line tool keeps the name `tau2`.

## Why it suits the workshop

A sweep repeats the same eval across several configurations, so run time matters. The setup guide singles out the `airline` domain as small enough that a slice of 20 tasks takes roughly 5-10 minutes per model, and on that basis calls it a good stand-in eval for the sweep exercise.